**My Go agent makes lots of tool calls and the old results pile up in the conversation. Can the Claude API clear them, and what does the config look like?**

Yes, through context editing, a beta feature. Enable `anthropic.AnthropicBetaContextManagement2025_06_27` in `Betas`, add an `OfClearToolUses20250919` edit, and call `client.Beta.Messages.New`. In the Anthropic Go SDK, this goes on `anthropic.BetaMessageNewParams`:

```go
ContextManagement: anthropic.BetaContextManagementConfigParam{
    Edits: []anthropic.BetaContextManagementConfigEditUnionParam{
        {OfClearToolUses20250919: &anthropic.BetaClearToolUses20250919EditParam{
            Trigger:      anthropic.BetaClearToolUses20250919EditTriggerUnionParam{OfInputTokens: &anthropic.BetaInputTokensTriggerParam{Value: 30000}},
            Keep:         anthropic.BetaToolUsesKeepParam{Value: 3},
            ClearAtLeast: anthropic.BetaInputTokensClearAtLeastParam{Value: 5000},
        }},
    },
},
```

`Trigger` is given in input tokens here, `Keep` in tool uses, and `ClearAtLeast` in input tokens. The numbers 30000, 3 and 5000 are sample values, so choose ones that suit your agent.